The design plugin in Anthropic's knowledge-work-plugins repository defines six connector categories. Each has a placeholder, written with two leading tildes, that plugin files use to mean whatever tool the user connects in that category:

- Chat: `~~chat`
- Design tool: `~~design tool`
- Knowledge base: `~~knowledge base`
- Project tracker: `~~project tracker`
- User feedback: `~~user feedback`
- Product analytics: `~~product analytics`

The list appears in a table in the plugin's CONNECTORS.md file.